The team behind a customer-support widget logs which model wrote each reply. Since adding backup models for declined requests, they have kept logging the model name they sent, and the dashboard may now be wrong.

With client-side fallback, the beta SDK middleware that retries a refused Messages API request on the next listed model, the response names the model that actually answered. In the Python SDK that value is `response.model`. The response also carries `fallback` blocks, which mark the handovers from one model to another. Server-side fallback reports both things as well.

```python
from anthropic import Anthropic, BetaRefusalFallbackMiddleware

client = Anthropic(
    middleware=[BetaRefusalFallbackMiddleware([{"model": "claude-opus-4-8"}])],
)
response = client.beta.messages.create(
    model="claude-opus-5-5",
    max_tokens=1024,
    messages=[{"role": "user", "content": "How do I reset my router?"}],
)
print("Served by", response.model)
```

Logging `response.model` records `claude-opus-4-8` whenever that model took over.